**Do Haiku subagents beat simply running some of my tasks at lower effort on Opus?**

On Anthropic's internal coding benchmark (134 repository tasks, Claude Managed Agents), the two approaches could not be told apart. Anthropic drew a straight cost-quality line between Claude Opus 5.5 alone at `low` effort and alone at `medium`, representing a split of tasks between those levels. That line is a calculation and was never run.

A Claude Opus 5.5 orchestrator at `medium` with Claude Haiku 5.5 subagents at `medium` was then compared with the line at its own cost. With a 113-word delegation prompt it passed 0.5 percentage points more (interval 2.3 fewer to 3.2 more). Without the prompt it passed 1.1 more (1.2 fewer to 3.3 more). Both intervals include zero, so neither sits above or below the line.